The sign-in step of a logistics company's internal app stopped working overnight, although nobody changed its code. The developer on call wants to know whether the app's registration or its secret was touched.

Five activity types in the Claude Compliance API's feed, `GET /v1/compliance/activities`, cover this. The OAuth app itself is tracked by `platform_oauth_app_created`, `platform_oauth_app_updated` and `platform_oauth_app_revoked`. Its client secrets are tracked separately: `platform_oauth_app_client_secret_created` means a secret was created so the app can authenticate with it, and `platform_oauth_app_client_secret_revoked` means a secret was revoked so the app can no longer authenticate with it.

For a sudden failure, she starts with the two revocation types, passed to the `activity_types[]` filter:

```http
GET /v1/compliance/activities?activity_types[]=platform_oauth_app_revoked&activity_types[]=platform_oauth_app_client_secret_revoked
```

The first type points to the app as a whole, and the second points to one secret.